When an organization owner provisions a skill centrally in Claude, or a colleague publishes a skill to the organization, that skill becomes available to everyone in the organization. Members of a Team or Enterprise plan can see both kinds listed together by opening the Skills directory and selecting the tab named "Your organization."